**Q: After contract review, where does Anthropic see legal AI going?**

Into research, eDiscovery (the handling of electronic records for discovery in legal disputes) and matter management, among other areas. Anthropic's on-demand webinar "How legal teams put Claude to work" promises viewers a sense of where the workflow expands next, and describes the direction as "beyond contract review into research, eDiscovery, matter management, and more". The three named areas are therefore not a complete list. Anthropic presents them as the next step after the document tasks for which in-house teams and firms had been using Claude Cowork: contract review, redlining, extraction and drafting.